Messages in Anthropic's Python SDK (anthropic-sdk-python) gained a speed setting on 2026-10-15, together with a speed value reported under usage. Their names are `speed` for the parameter and `usage.speed` for the usage field. Model capabilities also received one more thinking type that day, `between_tools`. The release responsible for these changes was version 1.15.0.